**`match` and `action`: SDK spellings for a Claude Tag domain entry**

`match` and `action` are the two fields that the Claude Tag API compares to decide whether two domain entries in a Bundle are duplicates. A domain entry allows or blocks hosts. The order of the lists in `match` plays no part in the comparison. Some SDKs spell the fields differently:

| Field | C# and Go | Rust |
|---|---|---|
| `match` | `Match` | `request_match` |
| `action` | `Action` | `action` |

A duplicate returns `domain_already_exists` with status `409`. The Claude Tag API is in beta and limited to Claude Enterprise organizations.